**Before I design around a Claude feature, how do I confirm where it's offered?**

*I've built on the Claude API for a while and always assumed that I'd need to open each feature's page separately.*

A single page gives you the overall picture. The Claude Platform Features Overview lists the platform's features and says two things about each: what it is for and where it is available.

```bash
curl https://platform.claude.com/docs/en/build-with-claude/overview.md
```

Use the availability information to check that the feature is offered where you plan to run. The purpose descriptions help with the other design question, which is whether that feature or another one on the list fits your need.